`docker compose up --build -d` does two things when you use it to reinstate idle cleanup in self-hosted Claude Managed Agents after a rollback. It applies the limit from `.env` that determines when idle sessions' `/workspace` files are deleted, and it stops sandboxes that are running. Run it in the Compose directory of the release that is live, and only after every session has stopped running. Copy files you want to keep first, because sessions past the limit can lose them within minutes.

```bash
docker compose up --build -d
```